Educators may need personalized insights drawn from several educational data sources, trends and connections across datasets that point to targeted interventions, or AI-driven guidance while building personalized support plans. Those three needs correspond, in order, to dynamic data summaries, pattern recognition and strategic recommendations. According to Anthropic's case study, Claude powers all three on the educational platform of Panorama, alongside the company's generative AI tool Solara.